**Q: I've written prompts for years, and I can tell a good one by reading it. Why would I bother with a formal evaluation for my Claude prompts?**

Reading a draft doesn't tell you whether it is effective. You only find that out by evaluating it objectively. A prompt evaluation workflow, as taught in the Claude Academy course "Claude with Google Cloud's Vertex AI", runs the prompt through Claude on a dataset of sample inputs, has a grader score each response, and averages the scores into one measurement. When you edit the prompt, you run the same process again and compare the numbers. That loop improves prompts systematically and removes guesswork, because each change is judged by a measured score instead of an impression.